A weekly schedule in Claude Managed Agents leaves behind a session transcript for each run, and those transcripts remain until you remove them, because a session is a stateful resource. On data retention, the beta scheduled deployments feature is not eligible for zero data retention (ZDR). Self-hosted Managed Agents under Legacy ZDR is the one case outside that rule.